A ski resort's internal activity feed needs a small badge on every cloud conversation with Claude, showing where it came from. The developer has been guessing the origin from the owner's type and gets it wrong often.

The Compliance API remote session list (`GET /v1/compliance/apps/sessions/remote`, Claude Enterprise only, scope `read:compliance_user_data`) states the origin in `product_surface`, which names the product that created the session:

- `cowork_remote` is Cowork in the cloud. It covers sessions started on claude.ai web or mobile, cloud runs of Cowork scheduled tasks, and the sessions that a chat in the unified Claude experience continues in.
- `claude_tag` is Claude Tag, started in Slack.
- `claude_projects` is the new projects experience.

The field can also be `null`, so the feed needs a neutral badge for that case. Values that the code does not recognize should pass through as they are, because new product surfaces ship.